**Our integration test tears down a Claude Managed Agents environment at the end of each run. Which status code should the teardown step assert?**

Assert 204. The DeleteEnvironment operation in Claude Managed Agents (beta) deletes the environment and returns HTTP 204:

```http
DELETE /v1/environments/{environment_id}
anthropic-version: 2026-10-21
anthropic-beta: managed-agents-2026-04-01
x-api-key: <your key>
```

A test that insists on 200 would flag a successful deletion as a failure. Through an SDK, the same operation is `client.beta.environments.delete` in Python and TypeScript, or `client.Beta.Environments.Delete` in Go. Deleting is distinct from archiving, which is `POST /v1/environments/{environment_id}/archive` and permanently makes the environment read-only.